**I assumed a 5-minute Claude cache entry gets rebuilt twelve times an hour. True?**

No, provided traffic keeps arriving. The 5 minutes work as a timer that resets on use. Each time a request reads a Claude prompt cache entry, the entry's timer is refreshed, and the refresh adds no charge beyond the read itself. The 1-hour TTL (time to live) behaves the same way.

Take a code review bot whose requests share one system prompt and start every 3 minutes. The first request writes the entry and each later one reads and refreshes it, so the entry stays warm indefinitely. Two conditions apply: the requests must share the cached prefix, and their start times must be less than 5 minutes apart.